TAMKO Building Products made inventory its second AI lever, after reliability. CEO David Humphreys told Anthropic that Claude helped set smarter reorder points for raw materials than TAMKO's ERP (enterprise resource planning) system could. That cut inventory by $2.5 million in a pilot group, and he expected $5 to $6 million more. On maintenance parts, which TAMKO had tried to solve for more than 50 years, employees analyzed 61,000 part numbers across every plant to find duplicates and items no longer needed. Non-programmers were building their own tools to move parts between plants and cancel unneeded orders.